When the wrong input file has been turned into a Claude Message Batch (Messages API requests queued for asynchronous processing), knowing the batch's ID is enough to call it off from Java. The reply is a `MessageBatch` describing the batch under cancellation, so its status can be read straight away. In the Claude Java SDK, the method for this is `cancel` on `client.messages().batches()`.

```java
MessageBatch canceled = client.messages().batches().cancel(batch.id());
System.out.println(canceled.processingStatus()); // canceling
```